A build that breaks after only the middle number of the `anthropic-java` version changed is not necessarily a release mistake. If the application called an SDK internal that happens to be public but isn't documented or meant for external callers, a minor release is allowed to change it incompatibly. The same holds for changes judged unlikely to matter to nearly all users. These are the two stated exceptions to the SemVer conventions that the Anthropic Java SDK for the Claude API otherwise generally keeps.